Lucía, a systems administrator at a publishing house, has her Claude domain verified and her PingOne Environment Admin access ready. She wants Claude to show up as one of the apps her PingOne environment knows about, and she is looking at the admin console wondering where to begin.

The first step of PingOne single sign-on for Claude (Team plans, Enterprise plans, and Console organizations) is creating an application connection. In the PingOne admin console, Lucía goes to Connections → Applications → + Add Application. For the application type she selects "SAML Application," since Claude connects to PingOne over SAML. She names the application "Claude" and clicks "Configure." That leads into the SAML configuration, where she will enter the ACS URL and Entity ID from the WorkOS setup flow in Claude's Identity and access settings.